**Matching Claude's role to the kind of document**

For legal documents in general, the Claude Cookbook summarization guide casts Claude as "a legal analyst known for highly accurate and detailed summaries of legal documents." Once the input is known to be a sublease, the role narrows to name both the area of law and the document type: "You are a legal analyst specializing in real estate law, known for highly accurate and detailed summaries of sublease agreements." That tailored sentence is the system prompt, passed through the `system` argument of `client.messages.create` in the Python function `guided_sublease_summary`, which uses `claude-sonnet-5-5` unless another model is given.